**Q: Fields in a report-builder spec (Small Business plugin)?**

There are eight. In Anthropic's Small Business plugin, the report-builder skill defines each report in a structure called a report spec, laid out like this:

```
Report name:  <short, owner-recognizable>
Cadence:      one-off | weekly | monthly | quarterly
Period:       <the window each run covers>
Comparison:   <prior period | same period last year | target | none>
Grouping:     <dimension, or none>

Metrics:
  <name>  =  <formula>  [source]
  <name>  =  <formula>  [source]

Sources:      <connectors used, or "uploaded file">
Notes:        <anything the owner clarified>
```

Report name should be short and recognizable to the business owner. Period is the window that each run covers, and Grouping is a dimension such as location, or none. Sources lists the connectors used, or "uploaded file", and Notes holds anything the owner clarified.